Campaigns lasting 1-4 weeks for a launch or a sale are one of several social media jobs handled by a single part of the Bolta for Social Media plugin for Claude. The same part, according to the plugin's marketplace listing, sets up the user's voice and drafts posts in it, answers comments, posts weekly with Bolta routines, and covers deciding what waits for the user's yes. This component is named bolta.